The graphing skill in the claude-tag-data-viz plugin (GitHub repository anthropics/claude-tag-plugins) limits legends to charts with more than one series. Its wording is "Legends only when there is more than one series. A single series is named by the title." Claude treats this as a default of good charts, one it may deviate from when the data argues for it.